Cutting the average time to diagnosis "from 7.6 years down to just a couple of months, if not days" is a goal, and its starting point is the U.S. average that studies report for reaching a correct diagnosis of a rare condition. The goal belongs to Juno, the Claude-based AI health assistant for people with chronic illness, and the words are those of its co-founder and CEO, Marshall Gould.